Keeping a company's AI policy current requires knowing where things are stored, so Anthropic's ai-governance-legal plugin asks three questions at setup. Which folder or shared drive holds finished AI impact assessments, triage results and vendor AI reviews? Where is the real AI or acceptable use policy, which Claude must read to propose edits once drift turns up? Do output files use a naming pattern, such as `AIA_UseCase_YYYY-MM-DD`, or is naming ad hoc? These questions form Part 6, a step of roughly 1 minute in the cold-start-interview skill in the claude-for-legal repository.